**`CLAUDE_CONFIG_DIR` and a leading `~`**

`CLAUDE_CONFIG_DIR` tells Claude Code which config folder to use, and a `~` at the start of its value isn't expanded. The result is that each project gets its own config folder. Claude Code 2.1.352 (December 17, 2026) added a warning at startup that appears when the value begins with `~`.